`client.skills.versions.retrieve(version, *, skill_id)` and `client.skills.versions.delete(version, *, skill_id)` act on a single skill version in the Anthropic Python SDK. The version comes first, and the `*` makes `skill_id` a required keyword-only argument. `retrieve` sends GET `/v1/skills/{skill_id}/versions/{version}` and returns a `SkillVersion`. `delete` sends DELETE to that path and returns a `DeletedSkillVersion`.

```python
found = client.skills.versions.retrieve(version, skill_id=skill_id)
deleted = client.skills.versions.delete(version, skill_id=skill_id)
```